A developer whose Claude agent works well but costs more than planned has two model-related levers. One is reducing the effort level. The other is moving to Claude Sonnet 5.6 or Claude Haiku 5.5, both lower-cost models. Each trial should be judged on what a completed task costs. The baseline for these trials is the model recommended for starting most agent workloads, Claude Opus 5.6.